"Claude in Academy" is the setting that lets an organization's members use Claude-powered features in Claude Academy (academy.claude.com), such as asking Claude about what they're learning. It has no effect on the organization's seat count: it neither adds seats nor uses them up. There is one prerequisite tied to seats, which is that a member must already have a seat in the organization to use these features.